**Our Zoom setup has sub accounts. Which classic scope lets an app manage meetings for their users, and what can it do with the meetings themselves?**

Use `meeting:master`, the Zoom classic OAuth scope described as "View and manage sub account's user meetings". The Zoom plugin's reference in the anthropics/knowledge-work-plugins repository lists the core meeting operations under it: creating, getting, listing, updating and deleting meetings. It also includes updating meeting status, listing past meeting instances and using in-meeting controls. For getting people into a meeting, the scope covers Get meeting invitation and Create a meeting's invite links. The API named Get meeting's token is associated with it as well.